**Questions and answers: porting an Activity Feed client to other Compliance API endpoints**

*My client starts from the request below. Does it work on every platform?*

```bash
curl --fail-with-body -sS \
  "https://api.anthropic.com/v1/compliance/activities?limit=1" \
  -H "x-api-key: $ANTHROPIC_COMPLIANCE_ACCESS_KEY" \
  -H "anthropic-version: 2026-10-21"
```

It is the key-based form of a Compliance API Activity Feed call. Claude Platform on AWS and Claude Models on Google Cloud (Anthropic managed) take their own base URL and credentials instead of a key.

*Can I reuse my `after_id` logic for chats?*

Chats and chat messages share the feed's cursor scheme, with `after_id` and `before_id` fed by `last_id` and `first_id`. Time order differs, however. Activities are sorted newest first, so `after_id` reaches older ones, whereas chats and their messages are sorted oldest first. The parameter picks the page direction and the sort order fixes the time direction.

*What about users, groups, or projects?*

Those use page tokens: read `next_page` and send it as `page`. The same goes for organizations, project attachments, roles, role permissions, and group members, each with an endpoint-specific order. Local and remote sessions (newest first) and session messages (oldest first by default) use tokens as well.

*How do I page through files?*

Files have no pagination. Request each one by ID.

*Can a job pause over a weekend and continue a local session walk?*

It should not. A walk, meaning one pass through the pages, loses its tokens on the local session messages endpoint 24 hours after the first page, and then has to restart without `page`. The local session list accepts an old token, yet re-evaluates it against the current retention boundary, which can skip sessions. Finish both kinds of walk within 24 hours.